Yesterday an agent generated a full set of seating charts for a wedding-planning app, and the backup being restored today is older than that session. The developer has to find where Docker keeps those files and get them out.

Self-hosted Claude Managed Agents on Docker Compose gives each session a `/workspace` volume named `<project>-ws-<session-id>`. This command lists the volumes:

```bash
docker volume ls --filter label=cma-server.workspace=true
```

Running `docker volume inspect <name>` shows when a volume was created. He takes the project and session values from the volume's name, and then copies the files through a read-only mount:

```bash
project=<project>
session=<session-id>
docker volume inspect "$project-ws-$session" >/dev/null &&
docker run --rm --pull never --user 0 --entrypoint tar \
  --mount "type=volume,source=$project-ws-$session,target=/workspace,readonly" \
  "$project-sandbox" -C /workspace -cf - . > "workspace-$session.tar"
```

The result is one `.tar` file for that session, saved before the sandboxes start again.